**Google Calendar connector (Claude apps)**

The Google Calendar connector gives Claude access to your calendar information. A connector is an integration that links Claude to an outside service, and Google Calendar is one of several Google services that have one, alongside Gmail and Google Drive. It is distinct from the Gmail connector, which searches, drafts, sends and labels email, and it has a documentation page of its own.